**An organization-level check before shrinking request size**

A team that wants smaller requests in a long tool loop on the Claude Messages API should first look at two settings on its organization: whether Inference hooks are enabled, and whether HIPAA readiness is enabled. If the answer to either is yes, the server-side conversation feature that would let it send only new messages isn't supported for that organization. That feature is message threads, the beta requested with `thread` and the header `message-threads-2026-08-12`.